When an organization decides to stop paying for its Claude Team plan, the person handling it needs to know where the control lives. An Owner or Primary Owner finds it by navigating first to Organization settings and then to Billing. That path, Organization settings > Billing, is how the Team plan subscription is canceled, and it is available to those two roles.